**What error text should my UI show when a customer's Claude account can't pay?** *I wanted to display "Your credits ran out" on every 402.*

That wording could be wrong. Under Linked billing (beta, part of Claude Platform OAuth), where your app charges Claude API requests to a customer's organization, the API can refuse a request with a 402 when nothing on the billed organization's account can pay for it. The error to look for is `linked_organization_spend_limit_reached`.

The response doesn't say whether missing credit or a spend limit caused the refusal, so mention both: ask the customer to check their credit, the spend cap they set for your app, and their organization's monthly spend limit. The refused request is never billed to you instead.